**Q: When people say Claude Code "cloud session," where is the thing actually running?**

A Claude Code cloud session is a Claude Code session that runs on cloud infrastructure instead of on your own computer. There are two possible locations. The default is infrastructure that Anthropic manages. The other is your organization's self-hosted environment, which is used when the session is routed there. So if no routing to a self-hosted environment applies, the session runs on Anthropic-managed infrastructure. Cloud sessions are available on Pro, Max, Ultra, and Team plans, and to Enterprise users whose seat includes Claude Code.